On the wall of a software team's office hang user profiles written three years ago. An engineer admits nobody looks at them, and no one remembers whether they came from real interviews.

Three entries on the list of common persona mistakes in the synthesize-research skill, from Anthropic's product-management plugin, are worth checking here. Fictional personas are made up from assumptions rather than research data. Static personas are never updated as the product and market evolve. Personas without implications have no effect on decisions; in the skill's words, "a persona that does not change any product decisions is not useful."

The team can test each poster against these three: whether research data supports it, whether it reflects the current product and market, and whether it changes any product decision.